**Questions and answers about statuses and keys on Claude API user profiles**

These answers concern the beta `BetaUserProfile` object, the record of an end customer that `POST /v1/user_profiles` returns.

*Does `pending` mean the same thing everywhere?*
No. In `enforcement_status`, it requires an open restriction that an identity check can clear, a check the end user has submitted, a review by Anthropic that has not ended, and no open action whose `reason` is `account_compromise`. In `programs.cyber.status` (the Cyber Verification Program), when nothing is `active`, it means that an application or enrollment is under review, or that what Anthropic approved does not yet apply to this profile. There, `rejected` means the application or enrollment was declined.

*A profile has an open ban and an identity check under review. What is its `enforcement_status`?*
It is `banned`. The first matching rule wins: `banned` for any open `ban`, then `pending`, then `restricted` for any open action, and `unrestricted` when none is open.

*If tier `a` is active, are `b` and `c` active too?*
Not by implication. In `programs.cyber.tiers`, `a` is Specialized Access, `b` is Red Team Access and `c` is Defense Access, and each must be read separately.

*Which features does Enterprise Frontier Safeguards list?*
`programs.efs.features` uses the keys `cmek` for customer-managed encryption keys, `storage` for customer-owned storage, and `data_retention_exemption` for using models that normally require data retention without the data being retained.

*`storage` has no key. Is it inactive?*
That cannot be concluded. Keys appear for every feature the caller's organization may read, approved or not, and an absent key does not indicate an inactive feature.

*What should a client do with an unfamiliar tier or feature key?*
Ignore it. Anthropic may add both tiers and features.